An administrator named Grace keeps her organization's Claude Code plugins in an AWS CodeCommit repository. Its clone address has no `.git` at the end, and she needs Claude Code to clone it.

The usual shell command, `claude plugin marketplace add`, isn't the right tool here. It decides the source type from the form of the argument, and an `https://` URL that doesn't match a recognized git form is fetched as a `marketplace.json` file instead of being cloned.

For a host whose clone URLs don't carry the `.git` suffix, such as AWS CodeCommit, Grace adds the marketplace (the place plugins are installed from) as a git entry in the `extraKnownMarketplaces` setting instead. Claude Code clones a git entry whether or not its URL ends in `.git`, so she can use the CodeCommit clone address exactly as the host gives it.